A hotel group's purchasing department usually looks at one vendor agreement at a time, but at renewal season it has dozens. Its Python developer maintains a thread-pool script for the busy weeks and would like to retire it.

Dynamic workflows in Claude Managed Agents (beta) replace the script: the agent writes a program that the server runs across many agents in the background.

```python
agent = client.beta.agents.create(
    name="Contract Reviewer",
    model="claude-opus-5-6",
    system="You review contracts. When you're asked to review more than a few contracts, start a workflow run that reads them in parallel and combines the findings. Review one or two contracts yourself, without a run.",
    tools=[{"type": "agent_toolset_20260401",
            "default_config": {"permission_policy": {"type": "auto"}},
            "configs": [{"name": n, "enabled": False} for n in ("web_fetch", "web_search")]}],
    multiagent={"type": "multiagent_20261001", "workflows": {"type": "enabled"}},
)
```

The `multiagent` argument enables runs, `system` says when to start one, and `configs` disables the two web tools. The block's types need Python SDK 1.13.0 or later, and Amazon Bedrock doesn't accept `multiagent_20261001`. Set a session budget, as every agent in a run uses tokens.